`remind-about-invoices` is the reminder skill in MakeBox's Invoices & Payments for GoHighLevel plugin for Claude. For each late invoice it writes a separate payment reminder, fitted to how late that invoice is and to what the customer has already said. The reminder goes out from GoHighLevel by SMS or email, and only after the user approves it.